N26 and Anthropic were partnering closely to exchange best practices on AI development, according to Anthropic's customer story about the digital bank. The topics included multi-agent approaches and secure practices around the Model Context Protocol (MCP) and agent-to-agent communication, with a focus on highly regulated sectors such as the banking industry in which N26 operates.